**Q: My company is about to roll out Claude Enterprise and I've been put in charge. Does Anthropic have any training on planning the deployment?**

Yes. Claude Academy has a course on this subject, titled "Deploying Claude Enterprise with confidence: The five decisions that shape your rollout". As the subtitle says, it is framed around five decisions that determine how a Claude Enterprise rollout takes shape. The lesson titles cover whether to run one organization or many, how to define groups, which surfaces each group gets, connectors, governing customizations, spend caps and adoption signals. The course closes with a quiz and a completion badge. Look for it on Claude Academy under Courses, using the full title.